**Question:** Go developer here. My tool creates its own OpenTelemetry spans, but they don't sit under the tool span that the Anthropic SDK's tool runner emits. How do I get the parent right?

**Answer:** In Go, use the `ctx` that the tool runner hands to your tool as the starting point for those spans. That is what places them under the SDK's tool span. For nesting problems in general, in any language, there are two more things to verify. Make your SDK calls from inside one of your own spans, so that the SDK's spans have something to nest under. Also confirm that your tracer provider, the object that creates spans and passes them to the exporter, is set up and registered before the first traced call.